**Translating a compaction threshold from 0.x to 1.x of the `anthropic` Python SDK**

The beta tool runner, `client.beta.messages.tool_runner()`, can compact a conversation once it reaches a chosen token count. Where that happens changed between major versions of the `anthropic` Python SDK. Releases in the 0.x line offered client-side compaction through one argument:

```python
compaction_control={"enabled": True, "context_token_threshold": 100_000}
```

That argument was removed in 1.x, which relies on server-side compaction. Turning it on takes two arguments whose identifiers differ in punctuation. The beta name, `compact-2026-01-12`, uses hyphens and goes in `betas`. The edit type, `compact_20260112`, uses an underscore and goes in the `edits` list of `context_management`:

```python
runner = client.beta.messages.tool_runner(
    ...,
    betas=["compact-2026-01-12"],
    context_management={
        "edits": [
            {"type": "compact_20260112", "trigger": {"type": "input_tokens", "value": 100_000}}
        ]
    },
)
```

The trigger is the condition that starts compaction, and its `value` inherits the old `context_token_threshold`. One limit applies: the API's minimum for that value is 50,000. Anything smaller is lifted to the minimum, and whoever performs the upgrade should tell the code's owners about the change.

| Old `context_token_threshold` | New trigger `value` | Reason |
|---|---|---|
| 150,000 | 150,000 | Carried over unchanged |
| 100,000 | 100,000 | Carried over unchanged |
| 50,000 | 50,000 | Equal to the minimum, so allowed |
| 40,000 | 50,000 | Below the minimum, so raised |